A continuous improvement engineer notices that last night's production file was corrected after the report ran. He wants to run the report again but worries that the day will be counted twice and distort the comparison with last week.

The morning-plant-pulse skill in the Claude for Manufacturing plugin is idempotent, meaning a re-run overwrites that day's record on the same dashboard rather than adding a second one. It stores one day record per production day in the dashboard's own `pulse_days` collection, under a key of this form:

```
<site>_<YYYY-MM-DD>
```

Week-over-week movers, the figures that shifted against the previous week, come from those stored day records and never from a prior page. He can run the pulse again, and the new record replaces the old one for that site and date.